**Briefing: what a reader finds in a Clinical Trial Forecast report**

**Subject.** Clinical Trial Forecast is a skill in Anthropic's anthropics/life-sciences repository that runs in Claude Science and estimates whether a registered clinical trial will meet its goal. Its report style guide determines how the report is laid out.

**Length and order.** The guide sets a total of about 6–9k words, tables included. The sequence is a short Summary, one narrative and an appendix, with nothing after them except the model's parameter table and a short Methods note. A reader will find no methods primer, no standalone analysis essay and no separate analytical chapters.

**Where the conclusions sit.** Each section and subsection begins with the finding that most changes the decision. Evidence follows, and caveats come last. The bottom line states the recommendation or risk, the key numbers and conditions behind it, and the confidence. It carries about 20% more detail than a bare bullet so that it can stand alone. Any paragraph that could be removed without losing a decision-relevant fact is cut.

**How the narrative is organised.** It opens with the effect waterfall, whose bars set the order of the stages. The bars run from the phase 2 delta through the selection correction, haircuts and retention to the true phase 3 effect, and end at the observed effect.

**Navigation.** Level-2 headings mark report parts, and level-3 headings mark each trial or stage subsection. Bold run-in text, not a heading, labels material inside a block. Every bullet is a full sentence on its own line, the only layout in which lists render.

**Purpose.** The guide notes that the reader is sometimes on a phone and that density is no virtue in itself. Its goal is that a specialist finishes a section in ten minutes and trusts every number.